**Deleting a Skill that still has versions**

Deleting a Skill in the beta Skills namespace of the Anthropic Python SDK used to be refused as long as any version of that Skill existed. From 2026-08-27, with version 1.2.0, the deletion removed the Skill and every one of its versions. The result came back as `BetaDeletedSkill`, the replacement for `SkillDeleteResponse`. The method concerned is `client.beta.skills.delete()`.

```python
# Before 1.2.0: client.beta.skills.delete() returned SkillDeleteResponse
# From 1.2.0:   client.beta.skills.delete() returns BetaDeletedSkill
```